A weather station network converts technicians' field notes into schema-shaped records. Since the move to Claude Sonnet 5.6, an occasional response ends with a stop reason that the code's switch statement has never seen.

That value is `schema_enforcement_failed`. With structured outputs or strict tool use, Claude Sonnet 5.6 can return it in the rare case that a response doesn't match the schema. The earlier Sonnet and Haiku models that teams migrate from don't return it, which explains the missing branch. On Amazon Bedrock the same situation produces an error instead of this stop reason.

The handling is short: throw the response away and send the request again, with a cap on the number of retries. A JSON output should be used only when the stop reason is `end_turn`, and tool calls run only at `tool_use`.